The clinical-trial-protocol skill in Anthropic's anthropics/healthcare repository states that an ANDA (abbreviated new drug application) for a generic drug needs bioequivalence (BE) studies only. It names two: a single-dose pharmacokinetic (PK) study and, if applicable, a steady-state PK study. According to the skill, no efficacy or safety trials are needed, because the application relies on data for the Reference Listed Drug (RLD). The skill's README cautions that generated protocols are preliminary and are not medical, legal or regulatory advice.